Sellers of custom, engraved or printed items on Etsy may want buyers to supply details through a text field, a dropdown or a photo upload. Setting up such a field, with clear instructions and, if the seller wants one, an extra price, is called personalization. In the Claude marketplace plugin Variations & Personalization for Etsy, the skill that handles this on a listing is `add-personalization`.